**If I edit the system prompt of a Claude Managed Agents agent, doesn't that overwrite the configuration I had before?**

It doesn't edit the existing version in place. The agent object is immutable per version, so an update that changes the agent produces a new version. You can see this in the Ruby SDK by printing the version on the returned object:

```ruby
updated_agent = client.beta.agents.update(
  agent.id,
  version: agent.version,
  system_: "You are a helpful coding agent. Always write tests."
)
puts "New version: #{updated_agent.version}"
```

Versions are addressable as well. When creating a session with `client.beta.sessions.create`, the form `agent: {type: "agent", id: agent.id, version: agent.version}` names a specific one, and `client.beta.agents.versions.list(agent.id)` lists all of an agent's versions.